Hannah maintains the backend for a language-exchange app. She has to write the signed token that lets teachers run a video room and learners join it, and she is unsure what the token must contain.

According to the `ui-toolkit/web` skill in the Zoom plugin (repository anthropics/knowledge-work-plugins), the payload of a Zoom Video SDK JWT, the signed token used to join a session, has six required fields and one optional field:

| Field | Required | Meaning |
|---|---|---|
| `app_key` | Yes | The Video SDK Key |
| `role_type` | Yes | 0 = participant, 1 = host |
| `tpc` | Yes | Session/topic name |
| `version` | Yes | Always 1 |
| `iat` | Yes | Issued at (Unix timestamp) |
| `exp` | Yes | Expiration (Unix timestamp) |
| `user_identity` | No | User identifier |

Hannah gives teachers `role_type` 1 and learners `role_type` 0, puts the room's name in `tpc`, and fixes `version` at 1. She may leave out `user_identity`.